**Q: I clean up old Claude Managed Agents sessions regularly. My understanding is that deleting a session wipes out every file connected to it, including the inputs I uploaded. Is that so?**

Only part of that is true, because Claude Managed Agents treats two kinds of files differently. Files you upload with `POST /v1/files` are independent resources. They survive session deletion, and you can delete them yourself at any time.

Files that a session produced are scoped to that session and are deleted along with it. Before a cleanup, list a session's outputs with `/v1/files?scope_id=<session_id>` (this filter needs the `managed-agents-2026-04-01` header) and download anything you want to keep from `/v1/files/:id/content`.